**Sent versus never sent: Code Modernization usage counts compared**

The Code Modernization plugin (`code-modernization` in the `claude-plugins-official` marketplace for Claude Code) counts its use so that its next version can be better. It sends whole numbers only. The table sets what it reports beside what it withholds.

| Topic | Sent as a number | Never sent |
| --- | --- | --- |
| Command | Which plugin command was typed, and how far that system had got | Prompts or anything typed |
| Folder | Whether the path has a space or unusual characters | The path |
| Machine | Operating system, python status, and python version as `pyv` (major*100 + minor, so 311 is 3.11) | System names |
| Plugin | Version as `pv` (major*10000 + minor*100 + patch) | An identifier added by the plugin |
| Progress | `goal` (0 unknown, 1 understand, 2 uplift, 3 transform, 4 reimagine) and `done`, a sum of power-of-two step values from preflight 1 up to spec 32768 | File names |
| Results | Counts of rules, comparisons, verdicts and findings | Code |

The result counts are specific. `rules` and `p0` count business rules and the critical ones, while `rev_ok` and `rev_wrong` count rules a person confirmed or marked wrong. `eq_cases` counts old-versus-new comparison cases run, `eq_diff` differences or missing outputs nobody approved, and `eq_appr` differences a person approved. `v_proven`, `v_partly` and `v_not` count modules judged PROVEN, PARTLY PROVEN and NOT PROVEN, and `sec_crit` and `sec_high` count critical and high security findings.

At the end of a turn in which the counts changed, the plugin reports the newest system's progress and the last rule extraction's agents started, lost and unverified. It does so only in a folder holding plugin files such as `INTENT.md` or `PREFLIGHT.md`.